**`match` and `action` in a Claude Tag domain entry**

`match` and `action` are the two required objects in a request that adds a domain entry to a Bundle through the Claude Tag API (beta, Claude Enterprise only). `match` selects the requests that the entry applies to. `action` is `{"type": "allow"}` for an allow entry or `{"type": "block"}` for a block entry. The API reference and error messages call a domain entry a Bundle Domain.

```json
{
  "match": {"hosts": ["example.com"]},
  "action": {"type": "allow"}
}
```